Late results are the `tool_result` blocks that a call receives after its first result, which is the block in the `user` message right after the call. They belong to async tools on the Messages API and come in two kinds. One with `status: "running"` is a progress update, and the call stays open. Any other late result is the final result and ends the call. Claude Opus 4.8 and newer models accept late results, while a request with one returns a 400 error on an older model. This late result is a progress update:

```json
{ "type": "tool_result", "tool_use_id": "toolu_01", "content": "120 tests done so far.", "status": "running" }
```